**A certificate template that lists key purposes, used for a tunnel**

Some PKI templates add an extended usage list to each certificate and others omit it. Omitting it is acceptable for MCP tunnels on Claude Platform (research preview), but a list without `serverAuth` is not. Naming is stricter: a route such as `wiki` needs a DNS name of the form `<route>.<tunnel-domain>`, or the wildcard `*.<tunnel-domain>`, which serves every route. On a self-issued server certificate, the two places to check are `ExtendedKeyUsage` and the Subject Alternative Name.